**Don't all `_meta` keys in MCP need a DNS-style prefix?**

*I was reviewing a teammate's pull request and flagged a bare `traceparent` key in `_meta`, since I learned that keys there get a DNS prefix. They say it's fine. Who's right?*

Your teammate is. The Model Context Protocol (MCP) does have a DNS prefixing convention for keys in `_meta`, but SEP-414 (created 2025-04-25, status Final) documents an exception for the trace context keys `traceparent`, `tracestate` and `baggage`. Those three stay unprefixed. The reason is compatibility: existing implementations and the OpenTelemetry semantic conventions use the plain names, and MCP stays aligned with them. SEP-414 is kept as a historical record, so confirm current wording in the MCP specification and its changelog.